`choices[].finish_reason`, `choices[].index`, `model`, `created`, `object` and `id` all have full support in the OpenAI SDK compatibility layer, Anthropic's feature for testing the Claude API with an official OpenAI SDK. The first two belong to the single entry in the `choices[]` array. The remaining four sit at the top level of the response. Code written for OpenAI can read any of the six under its existing name, unlike `system_fingerprint` or `service_tier`, which are always empty.